DeepResearch Bench II results show that a more expensive Claude model does not always score higher. On the 44 tasks scored for every model, at default effort on the Messages API, Claude Opus 5.5 scored 2.4 points above Claude Sonnet 5.5 for 1.5 times the cost per task. Claude Fable 5.2 cost 4.3 times as much as Sonnet 5.5 with no measurable gain, and 2.9 times as much as Opus 5.5 for a score 1.9 points lower. Measure the gain on your own workload.